A language-learning app has three open questions on its engineering board. Mei wants to see what happens to the lesson-grading requests sent to Claude in batches. Daniel needs to follow a tool call after it reaches the team's own server. Their manager asks which learners consume the most tokens and which ones hit errors.

OpenTelemetry tracing on the Claude Platform, which Anthropic has made generally available, covers each question. Mei can trace Message Batches API requests, the ones her batched grading jobs send. Daniel can follow tool use into the team's MCP servers, the servers where those tool calls land. The manager's question is answered by tracking token usage and errors by end user, so the figures are broken out per learner. Anthropic named all three capabilities when it announced general availability.